The `/cost` command in Claude Code gained a prompt-cache line in version 2.1.251. The line is per session and reports four things: the hit ratio, the misses, the tokens re-cached, and whether the cache is warm or cold. Status line scripts received a matching object, `prompt_cache`, in the same release.